# Code review: moving an `ant` CLI script to Amazon Bedrock

A teammate adapted a shell script that uses `ant`, the official Claude Platform CLI, so that it runs on Amazon Bedrock and sends requests to a team URL.

```sh
export ANTHROPIC_BEDROCK_REGION=us-east-1
export ANTHROPIC_BASE_URL=https://gateway.example.com
export ANTHROPIC_CUSTOM_HEADERS=...
export ANTHROPIC_WORKSPACE_ID=wrkspc_...
ant beta:sessions connect
```

**Line 2: wrong variable.** With Bedrock in use, the CLI sends AWS credentials to Bedrock alone, so it ignores `ANTHROPIC_BASE_URL` and the `--base-url` flag. To redirect Bedrock requests, use `ANTHROPIC_BEDROCK_BASE_URL` or `--bedrock-base-url`. That value replaces both default URLs, `https://bedrock.{region}.amazonaws.com/anthropic` and `https://bedrock-runtime.{region}.amazonaws.com`. It is taken verbatim, so add `/anthropic` if the `beta:bedrock:*` commands need that path on the team URL.

**Line 3: no effect.** `ANTHROPIC_CUSTOM_HEADERS` is not applied on Bedrock. Delete the line so that nobody assumes those headers are being sent.

**Line 4: fine as written.** The workspace ID is still sent on Bedrock, as the `anthropic-workspace-id` header. The `--workspace-id` flag does the same job as this variable.

**Line 5: wrong command.** Attaching to a session on Bedrock is done with `ant beta:bedrock:sessions connect`, which stands in for `ant beta:sessions connect`.

The revised script below assumes that the team URL needs the `/anthropic` path:

```sh
export ANTHROPIC_BEDROCK_REGION=us-east-1
export ANTHROPIC_BEDROCK_BASE_URL=https://gateway.example.com/anthropic
export ANTHROPIC_WORKSPACE_ID=wrkspc_...
ant beta:bedrock:sessions connect
```